# Code review: a cleanup script that archives a federation rule

The script under review calls the Claude API's beta Archive Federation Rule endpoint to retire a workload identity federation rule, the object that mints OAuth access tokens for an external OIDC identity.

```bash
# ANTHROPIC_API_KEY holds our Admin API key
# Never run twice for the same rule
curl https://api.anthropic.com/v1/organizations/federation_rules/$FEDERATION_RULE_ID/archive \
    -X POST \
    -H 'Content-Length: 0' \
    -H 'anthropic-version: 2026-10-21' \
    -H "Authorization: Bearer $ANTHROPIC_API_KEY"
```

**Request shape: approved.** The route matches `POST /v1/organizations/federation_rules/{federation_rule_id}/archive`, with the string ID of the rule in the path. The empty body and `Content-Length: 0` are correct.

**Credential: must change.** The first comment describes a key that this endpoint rejects. The Bearer value has to be an OAuth access token with the `org:admin` scope.

**"Never run twice": remove.** A second run does no harm, because archiving is idempotent. The repeat call returns the rule, and `archived_at` still shows the original time.

**Workspace targeting: save it first.** Archiving empties both `workspace_id` and `workspace_ids` on the rule. If the team wants a record of what those fields contained, the script has to write it down before this call.

**Error handling: missing.** The script ignores failures. It should report the HTTP status together with `error.details.error_code` from the response body. One code to expect there is `sandbox_egress_restricted`, which arrives with status 403, and the general Claude API HTTP errors are possible too.